**Q: Something I've been wondering: when Claude Desktop starts up and hasn't fetched our settings yet, is it running with nothing from the admin console at all?**

From Claude Desktop 2.7032.0, a device that has already downloaded its settings has something to start from. Each device saves a copy of part of the most recent configuration it got from the Enterprise Admin Console. On the next launch, the app applies that saved copy before the current configuration has finished downloading.

Two things to remember: the copy is partial rather than the full configuration, and it doesn't survive a sign-out. When a user signs out of Claude Desktop, the app deletes the copy.